A lecturer reading the result files of a run notices that each finished one closes with the same odd marker, and she worries that it will turn up in the middle of a quoted lemma. In the math-proof plugin's siege skill, every finished result file ends with a bookkeeping line of this form:

```
=== END OF ANSWER … ===
```

The skill's script uses a query's end line to tell that the worker finished writing its answer. The plan brief, which instructs the judge sub-agent that plans each round, says of the line: "it is not part of the mathematics; leave it out of anything you splice or quote." When the judge carries a worker's argument into other text, it takes the mathematics and drops the marker.